**Ending code in a pod that is still `Terminating`**

Code in a self-hosted Claude Managed Agents sandbox pod can keep running while Kubernetes shows the pod as `Terminating`. To end it, kill the processes from inside the pod, after working out which session it serves, since hitting another session's pod ends that session's work:

```bash
kubectl -n cma exec <pod> -c worker -- /bin/sh -c 'kill -KILL -1'
```

List the sandbox pods again and look at the status, because the same name can reappear on a new pod. What follows is a force-stop of the session's queue entry, known as the work item, and then revoking and replacing the credentials that the sandbox could read.